**Unlink and link again: the route to new OAuth tokens with `offline_access` (Linked billing, beta)**

Unlinking a customer and having them link again is the procedure for getting new OAuth tokens when the connection is scoped `billing:attribution offline_access`. The connection is what ties the customer's Claude organization to your user profile in Linked billing, a beta Claude Platform feature for billing Claude API requests to customers. Simply repeating the approval with those two scopes achieves nothing: the code exchange returns `invalid_grant`, and the connection remains exactly as it was before.